Customer support, question answering over a company's internal documents, and financial or legal analysis are workflows that enterprises have set out to improve with Claude. According to the Claude Cookbook guide of July 2, 2024, a growing number of enterprises were doing so by building applications that give Claude access to their own documents and knowledge bases. That type of application is called Retrieval Augmented Generation, or RAG, and the three workflows are examples from a longer list.